Session logging is a setting in Claude for Excel, part of Claude for M365, that writes summaries of the conversation into the workbook. It is off by default. A user enables it either in the add-in's settings or by asking Claude to turn it on. The setting itself is saved in local storage and not in the workbook, which means that it applies to every workbook opened with that browser profile.